Now and then, a Go tool that drafts release notes for a mobile game studio prints half a paragraph from Claude and exits as though everything went well. Its code reads the reply incrementally in a loop and has no failure check once that loop is over.

With streaming in the Claude API Go SDK, the error check belongs after the loop. The stream comes from `client.Messages.NewStreaming`, and its events are read with `for stream.Next()`. When that loop ends, the program calls `stream.Err()` and handles any non-nil result:

```go
stream := client.Messages.NewStreaming(ctx, params)
defer stream.Close()

for stream.Next() {
    event := stream.Current()
    _ = event // print or store the text
}
if err := stream.Err(); err != nil {
    log.Fatal(err)
}
```

Adding those last three lines lets the release-notes tool report a failed stream. The value `params` is an `anthropic.MessageNewParams`, with a model such as `"claude-opus-5-6"`.